**`empty_row_height_pt` in `differentiation.json`**

`empty_row_height_pt` is an optional field of the `table` block in `differentiation.json`, the content file of Anthropic's `k12-lesson-differentiation` skill:

```
{type: table, headers[]?, rows[[]], empty_row_height_pt?}
```

On the Word path, where a renderer makes Word documents from that file, empty table cells count as writing space and receive a grade-banded minimum height automatically. The skill says not to set the field below about 70pt for prose rows.